After Claude added a reviewer's note to a Word proposal, a developer on a grants team opened the unpacked folder and found several XML files with "comments" in their names. He wanted to know where they came from and who had picked the comment's number.

They come from `scripts/comment.py`, the helper in the docx skill of Anthropic's anthropics/skills repository. The skill says that Word comments require six cross-linked files, and the script produces them. It writes `comments.xml`, `commentsExtended.xml`, `commentsIds.xml` and `commentsExtensible.xml`, along with the relationships and the content-type overrides.

The script also assigns comment IDs automatically, so a new comment's own ID is not part of the command. A call needs only the target and the text:

```bash
python scripts/comment.py unpacked/ "Fees & expenses cap is too low"
```